In a language-tutoring app, a learner taps "exam practice" twenty turns into a chat. The app, not the learner, now needs to tell Claude to change how it runs the lesson.

The Claude API has a mid-conversation system message for this: an entry with `role: "system"` appended to the `messages[]` array. It is meant for operator instructions, those from the application itself, that arrive after a conversation has started. Typical cases are a mode switch, updated context or dynamically injected state.

```json
{"role": "system", "content": "Exam practice is on. Ask one question at a time."}
```

The app appends this entry after the learner's latest user message and leaves the top-level `system` parameter unchanged, which keeps the cached conversation prefix intact. Support depends on model and platform. Claude Opus 5.6 and Claude Sonnet 5.6 are among the supported models, with no beta header, while Claude Sonnet 5 lacks the feature.